**I administer Claude Code for our engineering org. Can I give everyone a remote MCP server centrally without wiping out the ones they've set up themselves?**

Use `managedMcpServers` in managed settings, the settings your organization deploys. It provides remote MCP servers to every user and needs Claude Code v2.1.259 or later.

The servers that users add on their own stay in place. For the ones you provide, users are able to turn them off, but they have no way to edit or remove them.

Be aware of where the key applies. Claude Code ignores it with a warning in user, project and local settings. It also doesn't read the key in the Claude Desktop app's Cowork sessions, or in the app's Code tab on a third-party deployment.